**A browsing option is missing at work**

At his last job, an operations coordinator had Claude click through websites for him. At his new company, which is on a Team plan, he installs Claude Desktop and finds that one of the browsing choices he remembers isn't offered.

The place to look is his organization's settings. On Team and Enterprise plans, an owner controls both options: the built-in browser, which opens beside the conversation in Claude Desktop, and Claude in Chrome, the extension that lets Claude work in a person's own Chrome browser. The built-in browser is available on those plans unless the organization's owner has turned it off.

His next step is to ask his admin to check the browser use settings, which are covered in "Set up browser use", and to say which of the two options is missing.